A QA tester is planning checks for her team's upcoming upgrade of the library behind their Zoom app, and she needs two things: the exact name under which it is published and the place where its changes are recorded. The Zoom plugin's zoom-apps-sdk migration guide (GitHub repository anthropics/knowledge-work-plugins) points to both.

The Zoom Apps SDK is published on NPM as `@zoom/appssdk`, with its package page at https://www.npmjs.com/package/@zoom/appssdk. Its changelog is on the releases page of the GitHub repository zoom/appssdk, at https://github.com/zoom/appssdk/releases.

The changelog matters for her plan because the guide's upgrade checklist includes checking it for breaking changes, right after updating `@zoom/appssdk` in package.json and running `npm install`. She reads the releases page at that point, then moves on to the checklist's next step of testing all capabilities in the Zoom client.